**`ANTHROPIC_IDENTITY_TOKEN_FILE` in a SPIRE-enabled pod**

`ANTHROPIC_IDENTITY_TOKEN_FILE` points an application container at its identity token file for Claude API Workload Identity Federation. With SPIRE on Kubernetes, set it on the application container:

```text
ANTHROPIC_IDENTITY_TOKEN_FILE=/var/run/secrets/anthropic.com/token
```

The file is a JWT-SVID (signed workload JWT) written by a spiffe-helper sidecar. Both containers mount a shared `emptyDir` volume at `/var/run/secrets/anthropic.com`, and the sidecar also mounts the SPIRE Agent socket from the host. Give the volume `medium: Memory`: the SVID is a bearer token, and memory backing means it never reaches the node's disk.